Claude Platform on AWS and Claude Models on Google Cloud (Anthropic managed) handle Admin API workspace management differently from the direct Claude API. The Admin API is the interface for creating, listing and archiving workspaces and for managing their members. On these two cloud platforms, you send its calls to the platform's own base URL and authenticate with that platform's credentials, in place of Claude Console Admin API credentials such as a Console Admin API key.